**Two accounts, one workstation, repeated prompts**

Two lab technicians on alternating shifts share a workstation and one configuration directory. Each signs in to Claude Code with a personal account in the same organization, and the company settings prompt returns whenever they swap.

The cause is how Claude Code remembers approval of server-managed settings, the central configuration for Claude for Teams and Claude for Enterprise. With a claude.ai login saved by `/login` or `claude auth login`, or with the keyless Console sign-in, it keeps a single approval per organization. The account that approved most recently holds it.

In sessions where Claude Code asks for approval, the security approval dialog comes back in two cases: the settings that require approval have changed, or another account signs in to that organization. Each shift change matches the second case, so the incoming technician approves again.